**Remove repository in Claude Code Review**

**Remove repository** takes a repository out of Claude Code Review's list, after which another Claude organization can set that repository up. The control sits at the bottom of the dialog that opens when an admin clicks **Edit** on the repository's row in **Organization settings > Claude Ship** on claude.ai. Removal isn't possible while the repository's GitHub organization is covered as a whole. In that case, turn off the repository's **Code review** switch instead.